`kubectl apply -f runc.yaml` creates the Kubernetes RuntimeClass that self-hosted Claude Managed Agents uses for sandboxes under `runc`, the standard container runtime. The file contains this definition:

```yaml
apiVersion: node.k8s.io/v1
kind: RuntimeClass
metadata:
  name: runc
handler: runc
scheduling:
  nodeSelector:
    cma.anthropic.com/sandbox-node: "true"
  tolerations:
    - key: cma.anthropic.com/sandbox-node
      operator: Equal
      value: "true"
      effect: NoSchedule
```

Both the class name and the handler are `runc`. Do not remove `scheduling`: if that block is missing, sandboxes can run alongside your other workloads.